**I know `work.stats()` in TypeScript. What's the pattern elsewhere?**

*Is there a rule for guessing the stats and stop calls for self-hosted Claude Managed Agents (beta) in the other SDKs?*

There is. Each SDK keeps both calls under one namespace, and only the last method name changes.

| SDK | Queue stats | Stop |
| --- | --- | --- |
| Python, TypeScript, Ruby | `client.beta.environments.work.stats()` | `client.beta.environments.work.stop()` |
| Java, Rust | `client.beta().environments().work().stats()` | `client.beta().environments().work().stop()` |
| PHP | `$client->beta->environments->work->stats()` | `$client->beta->environments->work->stop()` |
| Go, C# | `client.Beta.Environments.Work.Stats()` | `client.Beta.Environments.Work.Stop()` |
| CLI | `ant beta:environments:work stats` | `ant beta:environments:work stop` |

Go and C# capitalize every part after `client`, while Java and Rust call each level as a method. Whichever you use, run these calls with your organization API key from outside the worker host.